Marcus supports two agents at an insurance software firm. Users of the chat-facing one want quicker replies, while the one that untangles difficult bugs should take its time. Both are defined through Create Agent (`POST /v1/agents`), the beta Managed Agents endpoint of the Claude API, where the `effort` field in the `model` config object sets how hard Claude works on each inference call.

Five levels exist. `low` favors latency over reasoning depth, `medium` balances the two, and `high` favors reasoning depth. `xhigh` is extra-high effort, and not all models accept it. `max` favors reasoning depth over latency.

Marcus gives the chat agent `low` and the debugging agent `max`:

```json
{"name": "bug-hunter", "model": {"id": "claude-opus-5-6", "effort": "max"}}
```

His requests include `managed-agents-2026-04-01` in the `anthropic-beta` header.